**Inviting people and adding payment in a new Claude Console organization**

Two tasks become available once a new Claude Console organization exists. Adding a payment method happens at platform.claude.com/settings/billing, the Billing page. Inviting colleagues and giving them roles like Admin, Billing, or Developer happens at platform.claude.com/settings/members, the Members page. Both can be done by whoever signed up to create the organization, who holds the title Primary Owner.